After spotting a typo in the title of a quoting helper she is about to publish for Claude, a developer at a printing company plans to fix it by sending the correct title as an extra form field alongside the files.

No such field exists. In the Plugins API for Claude Enterprise organizations, `POST /v1/organizations/plugins` takes a `multipart/form-data` body with three fields:

- `files[]`, the plugin's content.
- `marketplace_id`, optional, naming the destination marketplace.
- `release_notes`, optional, up to 5,000 characters. The notes are shown in claude.ai's version history and returned on the version.

The plugin's `name`, `display_name`, `description` and `manifest_version` all come from the uploaded files. She corrects the title in the manifest, `.claude-plugin/plugin.json`, before uploading, and uses `release_notes` for a message about the release. The request needs an Enterprise Admin API key with the `write:plugins` scope.